**A contractor left on Friday, and our Claude Admin API job ran on schedule. Is it safe to assume they're locked out?**

A job that ran is not proof that access is gone. When an Admin API request that removes access fails, the access stays in place, so your contractor may still have whatever that request was supposed to take away. Confirm the outcome of every removal individually. In Python, a workspace removal looks like this:

```python
client = anthropic.Anthropic()

removed_member = client.organization.workspaces.members.remove(
    "user_01WxYzAbCdEfGhJkMnPqRsTu", workspace_id="wrkspc_01JwQvzr7rXLA5AGx3HKfFUJ"
)

print(f"user_id: {removed_member.user_id}")
```

For a Claude Console organization, run it with an `org:admin` access token in `ANTHROPIC_AUTH_TOKEN` and with `ANTHROPIC_API_KEY` unset, because the SDK sends the API key when both are set. Have the job flag any removal that didn't succeed.